# Code review: nil handling in a Ruby SDK passenger schema

The change under review adds an input schema, a data class built on `Anthropic::BaseModel` from the Anthropic Ruby SDK.

```ruby
class Passenger < Anthropic::BaseModel
  required :name, String
  optional :seat, String
  optional :bags, Integer
  required :bag_weights, Anthropic::ArrayOf[Float]
end
```

**On `seat`.** The ticket says the seat must always be supplied, with `nil` meaning no preference. `optional :seat, String` does the reverse: it may be omitted, and it cannot be `nil` if provided. The declaration for "must be provided but can be nil" is `required` plus `nil?: true`. Only two seat values are valid, so `Anthropic::EnumOf[...]`, which restricts a field to a limited set of values, fits better than free text.

**On `bags`.** The ticket allows both a missing value and `nil`. That takes `optional` together with `nil?: true`.

**On `name`.** No change. Plain `required` means that the field must be provided and cannot be `nil`.

**On `bag_weights`.** `Anthropic::ArrayOf[Type]` declares an array of any supported type, so `Anthropic::ArrayOf[Float]` is valid as written. For later reference, `nil?: true` is also accepted inside `ArrayOf[...]` and `HashOf[...]`, as in `Anthropic::ArrayOf[String, nil?: true]`.

Suggested version:

```ruby
class Passenger < Anthropic::BaseModel
  required :name, String
  required :seat, Anthropic::EnumOf[:window, :aisle], nil?: true
  optional :bags, Integer, nil?: true
  required :bag_weights, Anthropic::ArrayOf[Float]
end
```

**Answer to the author's question about other ways to allow nil.** `Anthropic::UnionOf[Type1, Type2]` gives a field several possible types. Making `NilClass` one of the members produces an arbitrary nilable type, for example `Anthropic::UnionOf[String, NilClass]`.